`io.modelcontextprotocol/serverInfo`, the result `_meta` key that identifies the server software in Model Context Protocol (MCP) version 2026-07-28, holds a value that the server reports about itself. The protocol does not verify it. Its intended uses are display, logging and debugging. Clients SHOULD NOT use the value to change their behavior, and they SHOULD NOT rely on it for security decisions.